The only lawyer at a small hardware company wants a morning summary of upcoming releases, but nobody has connected the company's chat tool to Claude Code. Can he still get the summary?

He can. With the launch-watcher agent in the product-legal plugin of Anthropic's claude-for-legal repository, posting the digest to Slack requires a Slack MCP server configured in the user's environment. When no Slack MCP server is available, the agent is told to write the digest to a file instead, with a name such as:

```
launch-radar-[date].md
```

The agent file gives the reason: the filtering logic is independent of the delivery path. The step that picks out which Jira or Linear tickets likely need legal review works the same way whether the result lands in a Slack channel or in a file that he opens himself.